**I'm new to this. Back in late 2025, what did Anthropic tell people to do if they wanted help with an error right away, and which model answered?**

Anthropic's advice in "Fix software bugs faster with Claude," dated October 28, 2025, was to visit Claude.ai, its free web interface, and paste in the error message or simply describe the bug. The article said this would return instant analysis from Claude Sonnet 4.5, with actionable insights arriving in seconds. It called Claude Sonnet 4.5 "our most intelligent model yet," which was Anthropic's own description of the model at the time the article was published.